**Four general tools for Commerce Layer order history**

To search an organization's Commerce Layer orders from Claude, there is a tool called `orders-search`, and three companions sit beside it: `orders-stats`, `orders-breakdown` and `orders-date-breakdown`. Carts and returns have the same four types of tool (search, stats, breakdown and date-breakdown), so the set covers three resources in all. These tools belong to the Commerce Layer Metrics MCP server, which is listed in the Claude marketplace and interacts with the Commerce Layer Metrics API.